Owen coordinates volunteers for a food bank. A board member asks when the team agreed to change the delivery schedule, and Owen remembers the topic coming up in several meetings but not which one settled it. He needs an answer that he can trace back.

He keeps his notes in Granola, an AI notepad for meetings, which has a plugin in the Claude Marketplace. Its listing says: "Ask questions across your meetings and Claude finds the answer, citing the meetings it came from."

That covers both needs. The question can span many meetings, so Owen does not have to guess which one to open, and the citations tell him where the answer originated. With the plugin added, he asks Claude what was decided about the delivery schedule and looks at the cited meetings. Full meeting history needs a Granola Business or Enterprise plan.